A dental hygienist named Kwame keeps finding postings that look promising, and each application costs him an evening. He wants to know before he starts whether he is a real candidate for a given role.

The Recruiter BFF plugin, a free job search plugin in the Claude marketplace, is built for that check. Its listing says that when a job seeker pastes a job posting, the plugin tells them whether they are a match before they apply. The answer has three parts: a score from 1 to 5, the key requirements of the posting checked against the person's resume, and a straight answer to apply or skip. Kwame would paste the posting and read those three results before deciding whether to spend the evening on the application.